**I assumed building an agent meant writing software. I can't code, so is there a route for someone like me?**

One way to build an agent, taught in the Claude Academy course AI Fluency for Scientists (beta), happens through plain requests in a Claude chat. Do the work with Claude once, save that work as a skill you can trigger again, and then give the skill a schedule. The course's example is a weekly report on what is new in your field, set to run every Monday at 9 a.m. Two limits apply. If Claude can't save skills for you, ask it for a step-by-step guide. If your plan can't schedule work, trigger the skill yourself each Monday.